**Preparing a shell for quicker responses on Agent Platform**

Kwame is writing the setup guide for new hires at a mapping company whose developers run Claude Code on Google Cloud's Agent Platform. Some prefer Opus 5.6 and others Fable 5.2, and both groups want low-latency replies available from day one.

Those replies come from fast mode, which makes supported models up to 2.5x faster at a higher cost per token. On Agent Platform it needs the global region or the US or EU multi-region, and each model has its own region variable. Kwame's guide sets both in the shell, before Claude Code starts:

```bash
export VERTEX_REGION_CLAUDE_5_6_OPUS=global
export VERTEX_REGION_CLAUDE_FABLE_5_2=global
```

The first line applies to Opus 5.6, which requires Claude Code v2.1.354 or later for fast mode on this provider. The second applies to Fable 5.2, which requires v2.1.322 or later. Developers then still turn fast mode on, running `/fast` in each interactive session.